**We run all our custom tool calls through `asyncio.gather`. Can we treat Claude's computer use and browser use actions the same way?**

You can't. For the computer use tool and the browser use tool on the Claude API, sequential execution is mandatory. When Claude returns several of their member tool calls in one turn, called a batch action, run them in the order they appear and stop at the first failure.

Calls you skip after that failure still get a `tool_result` block with `is_error: true`, and each of the two tools defines the exact text to return for them. The freedom to choose concurrent or sequential execution applies to your other tools, where running in order and halting on failure is one valid option among several.